A meal-planning app has Claude work from a pantry list uploaded with a two-day lifetime. A user returns to the conversation after a long weekend and asks a follow-up question. The request fails without producing any answer, and the developer first suspects his prompt.

The cause is file expiration in the Files API on Claude Platform. A file uploaded with `expires_in_seconds` gets an `expires_at` timestamp. Once that moment arrives, a Messages request that references the file fails before inference, meaning the model never runs. Downloading the content of an expired file with `GET /v1/files/{file_id}/content` returns a 404 error.

Since the expiration cannot be changed after upload, the app should compare `expires_at` with the current time before sending a request. If it has passed, the app uploads the list again and uses the new `file_id`.